A job board rewrites employer postings into a consistent house style. Its developer built a small worker pool that fires Claude Messages calls one after another, waits for each reply and stores it. Nobody reads the rewrites until the next morning, yet the company pays full price for immediate answers.

The Message Batches API on Claude Platform suits this work better than synchronous Messages calls. The developer submits all the rewrite requests together, and the platform processes them asynchronously, meaning in the background with no reply held open. Costs drop by 50 percent and throughput rises. Most batches finish in less than 1 hour, though a batch expires if processing is not complete within 24 hours. The deciding questions are volume and patience: a large pile of requests with no need for instant responses points to batching.